**Giving a group control of design systems in standalone Claude Design**

To let a group on a Claude Enterprise plan publish, set the default, and delete design systems in standalone Claude Design, each member's role must be "Custom," and the group must be assigned a custom role that carries the right permission, which members then inherit. Build or edit that role at Organization settings > Roles. Its "Admin permissions" tab has a Product admin heading, where choosing "Can manage" for Claude Design Admin completes the role.